**How to work through a 1099 prep package from the tax-season-organizer skill**

The tax-season-organizer skill in Anthropic's Small Business plugin produces a 1099 prep package for an accountant to review. It opens with an H2 reading "1099 prep list" and the tax year, above a subline with the prepared date, "For review by your accountant," and "Not tax advice." Six more sections follow the header in order: summary, 1099-NEC candidates table, missing W-9 action list, near-threshold table, payment processor note and next steps checklist.

The closing checklist holds six action items for the accountant.

1. **Collect missing W-9s.** The numbered action list names the contractors who need to provide a W-9 form before filing. It shows the amounts paid and reminds the reader to request the form.
2. **Confirm unknowns.** The candidates table gives each payee's name, total paid, data sources, W-9 status and notes, and the status is on file, missing or unknown.
3. **Review near-threshold payees.** These have their own table, flagged for accountant review.
4. **Verify corporation exemptions.**
5. **Confirm 1099-K overlap handling.** According to the skill, PayPal and Stripe issue their own 1099-K forms, and payees paid through either platform are flagged in the candidates table. Where a contractor was paid exclusively that way, the accountant should confirm whether a 1099-NEC is needed as well.
6. **File by January 31.**